**Worked example: following one row of `STACK.md` from probe to gap**

`STACK.md` in anthropics/oncall-kit maps on-call capabilities to the connections that provide them. The fictional example in `examples/run1-webshop` lays this out as a table with four columns, Capability, Bound to, Probe result and Notes, and places a "Gaps" section and an "Access posture" section after it. A probe is a trial use of a binding, and each row reports how the trial went. Here are two rows from that example:

```
| Capability | Bound to | Probe result | Notes |
|---|---|---|---|
| `logs` | the CloudWatch Logs connection | ✅ ran a test query | groups: /svc/checkout, /svc/webhook-relay |
| `pager` | the Opsgenie connection | ⚠️ read last 5 incidents OK; listing services 403'd | read-only key lacks service scope — gap below |
```

**Step 1: read the mark.** The `logs` row shows ✅, which means the probe succeeded. The `pager` row shows ⚠️, which means a partial failure: reading the last 5 incidents worked, and listing services returned a 403.

**Step 2: read the note.** The cause given is that the read-only key lacks service scope, and the note points down to the gap.

**Step 3: find the entry under Gaps.** The partial failure is carried there and recorded, not papered over. The entry names a consequence, which is that the routing tree uses Slack group handles instead of pager escalation policies.

**Step 4: read the remedy.** The entry closes with "Fix: scope the key, then regenerate this file."